# Briefing: time claims made for Claude Code

Anthropic's product page for Claude Code, its coding product, makes statements about time at several scales. Three of the four below come from Anthropic, and one comes from a customer.

**Seconds.** Anthropic says that for code onboarding, the task of learning an unfamiliar project, Claude Code can map and explain a large codebase in a few seconds. It relies on agentic search, exploring the project on its own to work out structure and dependencies, and the user does not need to pick out context files by hand.

**Multiple hours.** Refactors and migrations are the examples here. By Anthropic's description, Claude Code is designed to follow imports across the repository, run the user's tests and continue when something breaks. When a decision is needed, it checks with the user.

**Hours or days.** Anthropic's general statement of scope reads: "Claude Code builds the plan, asks clarifying questions, and handles work that runs for hours or days."

**Days saved.** The customer statement comes from Anton Biryukov, a Staff Software Engineer. He said he can write EDA (exploratory data analysis) code in a notebook, covering "pulling data, training a model, and evaluating it with basic metrics", and then ask Claude to convert that code into a Metaflow pipeline. His estimate was that "This process saves 1-2 days of routine (and often boring!) work per model."

The first three durations describe how long the work itself runs. Biryukov's figure measures something different, the routine work avoided, and it is his account of his own process.